A veterinary clinic's staff have fallen into a habit. Receptionists DM Claude about appointment reminder wording, the nurses ask about stock lists in their own closed channel, and the clinic's open channels stay silent. The practice manager notices the same questions being solved repeatedly.

This is a pitfall with Claude Tag. DMs are right for work that is only one person's, and private channels are right for work that is only one group's. Used for everything else, they keep work private that did not need to be.

The manager can ask staff to check who each request is for. Reminder wording that any receptionist could reuse belongs in the public channel where front-desk work happens. There colleagues can read the answer and add to it, and corrections Claude saves go to the channel's notes and help everyone in the channel.